**Programmatic hooks in the Claude Agent SDK**

Programmatic hooks are callback functions passed directly to `query()` in the Claude Agent SDK. They run in your application process and are best for application-specific logic, structured decisions, and in-process integration. This Python callback returns a structured deny decision for Bash commands containing `rm -rf`:

```python
async def audit_bash(input_data, tool_use_id, context):
    command = input_data.get("tool_input", {}).get("command", "")
    if "rm -rf" in command:
        return {
            "hookSpecificOutput": {
                "hookEventName": "PreToolUse",
                "permissionDecision": "deny",
                "permissionDecisionReason": "Destructive command blocked",
            }
        }
    return {}

options = ClaudeAgentOptions(
    hooks={"PreToolUse": [HookMatcher(matcher="Bash", hooks=[audit_bash])]},
)
```